Only studio technicians may start a kiln firing at a pottery studio, so the MCP server checks who opened the agent's session. Some tool calls arrive naming nobody, and the developer's first draft lets those through.

With self-hosted Claude Managed Agents and single sign-on, a tool call's signed agent token can carry `actor_sub`, a claim that names the caller that created the session. The claim isn't always there. Tokens such as these can lack it:

- the token of a tool listing
- the token of a subagent's call
- every token of a session that the server API key created

Because the firing rule depends on the caller, the MCP server should refuse any tool call whose token has no `actor_sub`. A firing requested by a subagent, or from a session created with the server API key, can be refused as a result.